**Q: The import wizard finished and my projects show up in Claude Desktop. Am I done?**

Not quite. After importing claude.ai history into Claude Desktop on 3P (the setup that uses a third-party inference provider), open each imported project, review and accept its instructions, and add your files back. To use a project's folder in Chat, add the folder to the project again. Paste in the memory and instructions you saved, and reconnect the connectors you use.

On your organization's cutoff date, the last day users can access work in claude.ai, run the import once more. It picks up newer chats and won't create duplicates.